**`setting_sources=["project", "local"]` for hooks (Claude Agent SDK, Python)**

`setting_sources=["project", "local"]` is the `ClaudeAgentOptions` value to use when an agent's hooks, the scripts that run automatically around tool calls, are configured in `.claude/settings.local.json`. The `"local"` source corresponds to that file, so the list must include it for those hooks to load. The `"project"` entry covers the shared `.claude/settings.json`.

```python
from claude_agent_sdk import ClaudeAgentOptions

options = ClaudeAgentOptions(
    model="claude-opus-5-5",
    cwd="chief_of_staff_agent",
    allowed_tools=["Bash", "Write", "Edit", "MultiEdit"],
    setting_sources=["project", "local"],
)
```